Each time a customer of a travel-itinerary service asks for pirate-themed copy or a different toolset, the backend clones the whole assistant, tweaks the copy, uses it once and abandons it. Hundreds of near-duplicates have piled up.

Claude Managed Agents (beta) handles one-off changes without clones. When creating the session with `client.beta.sessions.create`, pass `agent` as an `agent_with_overrides` object:

```python
agent={
    "type": "agent_with_overrides",
    "id": "agent_abc123",
    "system": "Describe each stop in a pirate's voice.",
}
```

Besides `type` and `id`, every field is optional: `version`, `model`, `system`, `tools`, `mcp_servers` and `skills`. What the developer supplies is overridden for this session alone. One caution applies to `model`: the agent's own `effort` isn't carried into a `model` override, so leaving `effort` out means that model's default effort level.